A named budget acts as the spending approval in `/claude-api latency-optimize`, the claude-api skill's latency workflow for Claude API applications. It covers every billed run that fits inside it and nothing past it. Without a yes, no billed run takes place. Agreeing to move to a sibling guide, meaning a related workflow such as `cost-optimize`, only starts that guide. The sign-offs and billed runs belonging to the sibling still need their own yes.